**Resuming eval work days after the baseline**

A baseline taken on Monday and a candidate scored on Friday may differ by a few points even if the edit did nothing, because unchanged code often shifts that much across measurement days. While iterating on a Claude-powered app against a fixed eval, keeping an edit on the strength of that gap would be a mistake. Whenever elapsed time or an altered environment separates the two runs, the app without the edit is scored next to the candidate, and the keep decision uses that fresh figure. This companion run is the no-change control.